# Direct groups and SCIM groups compared: RBAC Groups in the Claude Platform Organization API

An RBAC (role-based access control) Group is a group of users in a Claude Enterprise tenant. In the Claude Platform Organization API, a group's source type shows where it came from, and that origin determines what the API may change.

**Source type `"direct"`.** A group created through the API, with `POST /v1/organizations/rbac_groups`, has this type.

**Source type `"scim"`.** A group provisioned by an identity provider has this type.

Three calls read group data. `GET /v1/organizations/rbac_groups` lists the tenant's groups, `GET /v1/organizations/rbac_groups/{rbac_group_id}` retrieves one by ID, and `GET /v1/organizations/rbac_groups/{rbac_group_id}/members` lists a group's members.

The restrictions on `"scim"` groups concern the calls that make changes:

| Change | Call | Rule for `"scim"` groups |
|---|---|---|
| Update the name | `POST /v1/organizations/rbac_groups/{rbac_group_id}` | Cannot be modified via the API |
| Add a user | `POST /v1/organizations/rbac_groups/{rbac_group_id}/members` | Membership cannot be modified via the API |
| Remove a user | `DELETE /v1/organizations/rbac_groups/{rbac_group_id}/members/{user_id}` | Membership cannot be modified via the API |
| Delete the group | `DELETE /v1/organizations/rbac_groups/{rbac_group_id}` | Cannot be deleted via the API while a directory is connected |

Deletion is the only one of these four rules that carries a condition: it is blocked for a `"scim"` group while a directory is connected. The rules on renaming and on membership come with no such condition.